**A gcloud token in place of an Anthropic API key**

The command `gcloud auth application-default print-access-token` prints a Google access token, and shell substitution drops it into a curl header:

```bash
-H "Authorization: Bearer $(gcloud auth application-default print-access-token)"
```

On api.anthropic.com the same header would hold `$ANTHROPIC_API_KEY`, but for requests to `claude.googleapis.com` the Google token fills that spot. A platform registering an end customer uses this header to authenticate Create User Profile on Google Cloud (Anthropic managed).